Public records are what Anthropic uses to verify an applicant, and the applicant is expected to be an established organization. A company that fits should plan for a review that can last several weeks after it applies in the Verification Portal, Anthropic's site for program applications. Availability is governed by the agreement that the company has with Anthropic, for instance the Service Specific Terms, the Commercial Terms of Service, and the Internal use only terms. The offering described here, still in beta, is Enterprise Frontier Safeguards.